**Gaps in Purview label blocking**

Claude Desktop on 3P's Microsoft 365 connector does not check labels on Teams messages, calendar events, site pages, meeting transcripts, new files, new email, or files inside a moved, copied or deleted folder. Until Microsoft indexes a label, search may reveal a blocked file's name or an email's headers. Files are checked by extension; email and attachments go by the email's label; Word, Excel, PowerPoint and PDF attachments also by their own, apart from .doc, .xls and .ppt. It refuses OneNote, Loop and Whiteboard items. This describes `sensitivityLabels` on the `microsoft365` entry in `managedMcpServers`.